`MSYS_NO_PATHCONV=1` is the prefix that the Zoom plugin's Build Errors Guide for the Zoom Video SDK for Windows places before an MSBuild command run from Git Bash, where it prevents path conversion issues. The pattern also uses the full path to MSBuild.exe in quotes, and any path with spaces must be escaped or quoted:

```bash
MSYS_NO_PATHCONV=1 "/c/Program Files/Microsoft Visual Studio/2022/Community/MSBuild/Current/Bin/MSBuild.exe" \
    YourProject.vcxproj \
    /p:Configuration=Release \
    /p:Platform=x64 \
    /t:Build \
    /verbosity:minimal
```